Tomás, who runs IT for a logistics company, is building next year's change calendar and wants every hard cutoff that affects the AI assistant on staff laptops. Those laptops run Claude Desktop, and some staff let Claude act without approving each step, which is Auto mode.

One date belongs on his calendar. Claude Desktop's sessions are run by Claude Code, and Claude Code has a built-in safety check that reviews Auto mode actions when the model provider doesn't review them. That built-in check ends on February 16, 2027, at 10 AM Pacific Time, which is 18:00 UTC. The end applies to all organizations, so Tomás's company is included along with everyone else. He enters the 18:00 UTC time for his European offices and schedules the preparation work, confirming the provider's review and updating devices, to finish before it.